**Q: How do I see how full Claude Code's memory is and what's eating it?**

Use the `/context` command:

```
/context
```

It reports the state of the context window, the finite space Claude can hold in working memory during a Claude Code session. The output has three parts: a high-level overview of the context size, the categories taking up the most space, and a visual graphic showing the breakdown.

Prompts, file reads, tool calls and tool call results all add to the window, so the breakdown is useful in a session you have been working in for a while. From there, you can run `/compact` to summarize if you are continuing the same feature, or `/clear` to reset if you are starting something new.